How can a scheduled job tell whether Anthropic has published a fresh file of companies that qualify for no-retention handling? A developer at a call-center coaching product has been emailing colleagues to ask.

Anthropic's zero data retention (ZDR) eligibility list can be fetched with two requests, which work only on the Claude API: one finds the newest version, and the other downloads its file. Both need the `platform-efs-attestation-2026-11-05` beta, which the SDK and the CLI send automatically. The first request in the Python SDK:

```python
client = anthropic.Anthropic()

page = client.beta.user_profiles.eligibility_lists.list(
    policy="efs_edc_20261119",
    limit=1,
)

for version in page.data:
    print(version.id, version.file.size_bytes, version.file.sha256)
```

Each entry in `data` has the `type` `eligibility_list`, plus `id`, `policy`, `file.size_bytes`, `file.sha256` and `created_at`. The job passes that `id` to the download request, once per version.